**Worked example: one tool round trip in MCP sampling messages (TypeScript)**

A Model Context Protocol server uses sampling (`sampling/createMessage`, a request for a model response from the client) to answer a question about the temperature in London with a `get_weather` tool. The types below are those of SEP-1577, created 2025-09-30, a Final proposal kept as a historical record; the current specification may differ.

```typescript
declare const question: TextContent;
declare const weatherBlocks: ContentBlock[];

const messages: SamplingMessage[] = [
  { role: "user", content: question },
  { role: "assistant", content: [{
      type: "tool_use",
      name: "get_weather",
      id: "call_1",
      input: { location: "London" },
  }] },
  { role: "user", content: [{
      type: "tool_result",
      toolUseId: "call_1",
      content: weatherBlocks,
      structuredContent: { temperature: 20, condition: "sunny" },
  }] },
];
```

The first message holds a lone block and the others hold arrays. Both forms are valid, because SEP-1577 turned `SamplingMessage` into `UserMessage | AssistantMessage` and let each one carry a block or a list of blocks. Earlier, a message had exactly one text, image or audio block.

The second message carries `ToolUseContent`, whose four required fields are `type: "tool_use"`, `name`, `id` and `input`. The third carries `ToolResultContent`, which requires `type: "tool_result"`, `toolUseId`, `content` and `structuredContent`, and accepts optional `isError` and `_meta`. The server runs the tool itself before sending that third message, which may contain no other content types.

This layout resembles the Claude API, which has only `"user"` and `"assistant"` roles and passes `tool_use` and `tool_result` as typed content parts. OpenAI's API arranges the same exchange differently: `tool_calls` are nested in the assistant message, and the result returns in a `"tool"` role message with a `tool_call_id`, alongside the `"system"`, `"user"` and `"assistant"` roles.